**`close_tab` return value? And the other tab actions? Writing a driver for Claude's browser toolset.**

`close_tab` returns nothing. The other three return tab data:

- `new_tab` returns a tab entry.
- `switch_tab` returns a tab entry.
- `list_tabs` returns a list of tab entries.

For all four, Claude reads only the `browser_state` block, which the SDK builds from your driver's state report (`_browser_state` in Python, `browserState` in TypeScript). No confirmation line accompanies it, unlike a click action, where Claude reads something like `Clicked.` These return types apply to subclasses of `BetaAbstractBrowserToolset20260801`, the browser toolset class that is in beta in the Anthropic Python and TypeScript SDKs.